Claude Motion, Claude Tag, Enterprise search, and project sharing and collaboration are features limited to Claude's organization plans. Claude's pricing page marks all four as included on Team, Enterprise (self-serve) and Enterprise (sales-assisted). None of the individual plans has them: Free, Pro, Max and Ultra each show "No" for these four features.